"One or more URLs matched no objects." is the message to watch for when you check a customer-owned Cloud Storage bucket for Enterprise Frontier Safeguards (EFS), a Claude Platform beta. If it persists after your test requests, get in touch with your Anthropic account team. A listing that returns objects confirms Sealed Safety Data is arriving, though not Transcripts or Safety Cases. The check is a `gcloud storage ls` of `slab/`, built from the apply command's `bucket_name` and `organization_id`:

```bash
gcloud storage ls gs://acme-claude-retention/8a3f2c1e-5b7d-4e9a-a1c6-2f4e8d0b7c35/safeguards-data/slab/
```